# How to Read a Memory Store with `anthropic_beta_memory_store`

This procedure retrieves an existing memory store, a named container for agent memories, with the Anthropic Terraform provider. The provider is in public beta, so later breaking changes may require updates to a configuration.

**1. Declare the provider.** Use `source = "anthropics/anthropic"`, the only official address, and run `terraform init` to install it from the Terraform Registry. A provider runs with access to your Anthropic credentials, and one installed from any other address could read them.

**2. Add the data source.** Supply `memory_store_id`, its one required argument, replacing the placeholder with the store's real ID.

```hcl
data "anthropic_beta_memory_store" "example" {
  memory_store_id = "memstore_..."
}
```

**3. Add beta values only if you need extra ones.** The data source sends `agent-memory-2026-07-22` in the `anthropic-beta` header every time, together with the provider's own `betas`. The optional `betas` argument, a list of strings, adds more values to that header.

**4. Use the read-only attributes.** There are seven: `id`, `name`, `description`, `metadata`, `created_at`, `updated_at` and `archived_at`. The `id` is the store's `memstore_...` ID. All three timestamps are RFC 3339 strings, and `archived_at` is `null` for a store that hasn't been archived.

**5. Read `metadata` for your own labels.** This attribute is a map of strings holding key-value pairs for your own use, such as the end user that the store belongs to. Expect at most 16 pairs, with keys of 1 to 64 characters and values no longer than 512 characters. Lists can't be filtered by metadata.